A freelance journalist is drafting an article on how people around the world use Claude. He has heard that public data on this exists and wants to query it from Claude, but he worries that a connected tool might let him alter records by mistake.

The Anthropic Economic Index plugin addresses both points. It is listed in the Claude marketplace on claude.com, with the description "Explore public data on how the world uses Claude". The plugin queries the Anthropic Economic Index, a public dataset of Claude usage across countries, occupations, and tasks. It is read-only, which means it retrieves data and does not change it.

To set it up, he opens https://claude.com/marketplace/plugins/economic-index and selects "Add to Claude", which opens in a new tab.